The `forecasting` skill in the StockPilot workshop defaults to flagging an order for review, rather than auto-ordering, when the sales lift from a promo is uncertain. Its stated reasoning is that "Over-ordering on a promo is recoverable; under-ordering is a stockout during peak attention." The skill adds a rule for the end of a promotion: if the promo end date is known, the agent should account for the post-promo dip so the channel isn't left overstocked the week after.